**Q: We're moving our Claude Code self-hosted runners onto the Agent Proxy. Should I leave direct access to the Anthropic API open permanently as a fallback?**

Keep a quick way to reopen it, but don't leave it open. With the self-hosted Agent Proxy (public beta), direct API access is for two cases: runners that register directly instead of through the proxy, and a rollback of the proxy. While it is open, sessions can reach the Anthropic API directly too.

Close it once every runner it covers registers through the proxy and passes the token check. After you reopen or close the access, run the egress check script and confirm that each line prints `PASS`.